**Q: I installed Claude Code natively on Windows to get rid of the Python SDK's `Refusing to execute batch script` error, and it's still there. What did I miss?**

Check `cli_path`. While `ClaudeAgentOptions(cli_path=...)` is set, the Python Claude Agent SDK skips discovery, so a native install alone can't take effect. Point the option at a `claude.exe`, or remove it.

The goal is to hand the SDK a native executable in place of a `.bat` or `.cmd` script. Besides correcting `cli_path`, you can install Claude Code natively from PowerShell:

```
irm https://claude.ai/install.ps1 | iex
```

On x64 Windows, installing the `claude-agent-sdk` wheel also works, since it bundles `claude.exe`. With either install, a `cli_path` still aimed at a batch script has to be changed or removed.